**Resuming a backgrounded conversation in Claude Code 2.1.359**

Resuming a conversation that moved to the background was improved in Claude Code 2.1.359, released January 5, 2027. When you resume the old copy of such a conversation, it says that the conversation moved to the background. It also shows the command that opens the newer copy, so you can continue from there.